**Q: Walk me through it: how does a GitHub issue turn into a deployed app in the riv2025-long-horizon-coding-agent-demo?**

In this archived Anthropic demo from AWS re:Invent 2025, the chain runs in this order:

1. A GitHub issue gets a reaction.
2. The workflow `issue-poller.yml` detects approved issues.
3. The workflow `agent-builder.yml` acquires a lock and invokes AWS Bedrock AgentCore.
4. `bedrock_entrypoint.py` clones the repo and resolves config.
5. `claude_code.py` wraps the Claude SDK and runs the agent session.
6. Claude builds the app and commits it to the `agent-runtime` branch.
7. The workflow `deploy-preview.yml` builds the app and deploys it to CloudFront.

The three `.yml` files are GitHub Actions workflows, and the two Python files between them prepare and run the agent session.